**How a Claude Mythos-class model traced an unlocked boot-time key**

A Claude Mythos-class model used by Booz Allen found an unprotected security key, which a device's power-on code relied on to decide whether to lock or erase itself, by following one setting through two programs written in two different languages. It then confirmed that nothing ever locked the key. As Anthropic described it on October 6, 2026, the protective setting was switched off when the key was first saved, the code that wrote the key to hardware passed the setting along uncorrected, and a separate safeguard that could have locked the key afterward was never turned on.